Tomás runs support for a web app and is adding a link to the team wiki that should open Claude Code in the browser with "Fix the login bug" already typed and the `acme/webapp` repository chosen. His first draft has the sentence pasted in with its spaces intact, and he isn't sure that's right.

The query parameters that pre-fill a Claude Code cloud session at claude.ai/code need each value URL-encoded. In his prompt, every space becomes `%20`:

```text
https://claude.ai/code?prompt=Fix%20the%20login%20bug&repositories=acme/webapp
```

Opening this link shows the new-session form with the prompt filled in and the repository already selected. The `prompt` parameter carries the text for the input box, and `repositories` carries the `owner/repo` slug. If Tomás adds `environment` with an environment's name or ID, that value needs URL-encoding too.